`events.stream` is awaited before any `user.message` is sent in the basic Claude Managed Agents streaming loop for custom tools (tools that the client runs). The call opens the live event stream of the session, and the message follows while that stream is open. In the TypeScript SDK's beta namespace:

```typescript
const stream = await client.beta.sessions.events.stream(session.id);
await client.beta.sessions.events.send(session.id, {
  events: [{ type: "user.message", content: [{ type: "text", text: "..." }] }],
});
```

The reference custom tool loop, which reads the session's history when it starts, is an exception: there the `user.message` is sent before the loop begins.